Acknowledgment of a Claude Managed Agents webhook is done through the HTTP status of the endpoint's response: any 2xx status counts. No single code is required, so 200 and 204 both acknowledge the delivery. A Python Flask handler can finish its work and reply with an empty body:

```python
return "", 204
```

The acknowledgment is the last step of handling, after switching on `data.type` and fetching the resource by its named ID, such as `data.session_id`.